**Claude Whiteboards: An Overview**

Claude Whiteboards is a feature of Claude, the AI product made by Anthropic. It gives a team one shared board on which its members brainstorm together with Claude. Anthropic's Claude changelog files the feature under Artifacts.

The feature went through two stages of release. It entered beta in November, and a later changelog entry titled "Claude Whiteboards is now generally available" announced that it had left that beta and reached general availability.

Anthropic's announcement names three kinds of work that Claude can do on a board. The first is planning, in which Claude maps out a plan. The second is organizing, in which Claude takes the notes that everyone has contributed and groups them by theme. The third is conversion, in which Claude turns the board into a doc or a deck.

These tasks all act on the same shared board. A team that has filled a board with loose ideas can have Claude sort those ideas into themes, lay out a plan, or produce a document or slide deck from what is there. The announcement presents the three as alternatives that a team can call on, and Anthropic directs people who want to get started with Claude Whiteboards to the Help Center.